**Which MCP connector version do I want? I need screenshots back from a tool.**

Use `mcp-client-2026-11-21`. The MCP connector (beta) connects the Messages API to remote Model Context Protocol servers, and the name you send in the `anthropic-beta` header selects its version. The versions differ in two capabilities: pinned tool lists, which fix a server's tool list so it doesn't shift mid-conversation, and images returned by tools, such as charts and screenshots.

| Beta header | Pinned tool lists | Images from tools |
| --- | --- | --- |
| `mcp-client-2026-11-21` | Yes | Yes, except images the API leaves out |
| `mcp-client-2026-09-15` | Yes | No |
| `mcp-client-2025-11-20` | No | No |

Only the first row returns images. Send just one of these headers, and check that your platform accepts it.